**Storing a vault credential from a script: which stdin form?**

A credential body has two needs: the secret should stay out of temp files, and a missed body must not turn into a half-empty request. With Anthropic's `ant` CLI, a here-string fails the first need because the shell can place its contents in a temp file. A pipe can be missed, but on the beta command `beta:vaults:credentials create` the secret sits in the required `auth` field, so a miss makes `ant` stop without sending anything to the Claude API. The form that fits is `printf '%s' "$body" | ant ...`.